**Repairing meeting state after a missed webhook**

When a Zoom webhook never arrives, the stored projection of a meeting can fall behind. The Zoom plugin's distributed meeting fallback architecture reference fixes this by requesting `https://api.zoom.us/v2/meetings/{meetingId}` with a token from the token broker. A non-OK response leaves the store untouched; an OK one is merged, with API values preferred and projected values used when the API returns none:

```ts
const merged = {
  ...projected,
  status: apiState.status || projected.status,
  topic: apiState.topic || projected.topic,
  hostId: hostUserId,
  reconciledAt: Date.now(),
};
await deps.stateStore.put(meetingId, merged);
```

This poller is named `reconcileMeetingState(meetingId, hostUserId, deps)`.